**Q: The Claude Code chat in VS Code gets so full of tool calls that I lose track of the actual conversation. Is there some way to tidy that up without losing the details completely?**

Turn on Focus view, which Claude Code 2.1.221 added for VS Code. It is a toggle in the chat menu that hides tool activity behind a summary for each turn, and you can expand that summary when you want the details. A live indicator still shows the tool that is running. Besides the chat menu, you can toggle it with `Ctrl+Alt+F` or with the "Claude Code: Toggle Focus view" command.